# How to log where each tool call came from

An application that uses programmatic tool calling on the Claude API receives two kinds of calls: direct ones from the model, and ones made by Python that Claude runs in a code execution container (tool version `code_execution_20260120` or later, on a supported model such as `claude-opus-5-6`). A useful log separates them and records the responsible script.

**Know the response.** When a script reaches one of your tools, the API pauses and returns an assistant message with `"stop_reason": "tool_use"` and a `container` object holding `id` and `expires_at`. Its `content` may include a `text` block, a `server_tool_use` block named `code_execution` whose `input.code` is the script, and a `tool_use` block for your tool.

**Branch on `caller`.** Each `tool_use` block has this field. This Python function takes a paused response as parsed JSON:

```python
def log_calls(body, scripts):
    for block in body["content"]:
        if block["type"] == "server_tool_use" and block["name"] == "code_execution":
            scripts[block["id"]] = block["input"]["code"]
    for block in body["content"]:
        if block["type"] != "tool_use":
            continue
        caller = block["caller"]
        if caller["type"] == "direct":
            print(block["name"], "direct")
        elif caller["type"] == "code_execution_20260120":
            print(block["name"], "from code:", scripts.get(caller["tool_id"]))
```

The lookup works because `caller.tool_id` equals the `id` of the `server_tool_use` block that made the call. Direct calls carry only `{"type": "direct"}`, so they have no `tool_id` to read. The single programmatic branch suffices under `code_execution_20260521` too, since the tag is always `code_execution_20260120`.

**Keep the direct branch.** Even when every tool has `allowed_callers` set to `["code_execution_20260120"]`, that setting guides Claude without blocking a direct call, and it provides no security boundary.